**Q: Does Anthropic's finance plugin say how many years to keep reconciliations? And can each accountant use their own layout?**

The reconciliation skill in Anthropic's finance plugin defers to your organization on the first point. Its "Retention" best practice says to maintain reconciliations and their supporting detail according to the organization's document retention policy, so that policy sets the period. The supporting detail is kept along with the reconciliation itself. On layouts, the skill's "Standardization" practice says to use consistent templates and procedures across all accounts, which points away from each accountant using a personal format. Standardization and retention are the seventh and eighth of the skill's eight reconciliation best practices.